During a virtual panel on urban gardening, stage manager Ibrahim needs to take one speaker off the screen, drop a decorative border and hide a poll panel, all while the custom layout keeps running.

In the Zoom Layers API's immersive mode, where a Zoom App arranges the meeting video itself, each kind of drawn element has its own clearing method:

```javascript
await zoomSdk.clearParticipant({ participantUUID: 'uuid' });
await zoomSdk.clearImage({ imageId: 'id-from-drawImage-response' });
await zoomSdk.clearWebView();
```

The speaker is removed by `participantUUID`. The border is removed by the `imageId` that came back in the `drawImage` response, so the app must have kept that value. The poll panel is the app's webview, and `clearWebView()` takes no parameters per TypeDoc v0.16.36, as the Zoom plugin's guide in Anthropic's `knowledge-work-plugins` repository notes. Leaving immersive mode altogether is a different call, `closeRenderingContext()`.